**Design note: which setting goes on which object in Managed Agents (Go)**

A Go service built on Claude Managed Agents fills in two beta parameter structs from the Anthropic Go SDK. This note maps settings to them.

**`anthropic.BetaAgentNewParams`** describes the reusable agent and is passed to `client.Beta.Agents.New`. It holds `Name` (a plain string such as `"Coding Assistant"`), `Model`, `System` (for example `anthropic.String("You are a helpful coding assistant.")`) and `Tools`, typed `[]anthropic.BetaAgentNewParamsToolUnion`.

**The agent toolset** is one entry in that `Tools` slice, selected through `OfAgentToolset20260401`. It has two levels of configuration. `DefaultConfig` is for defaults across the toolset, the permission policy being one. `Configs` is a list of settings for particular tools.

```go
Tools: []anthropic.BetaAgentNewParamsToolUnion{{
    OfAgentToolset20260401: &anthropic.BetaManagedAgentsAgentToolset20260401Params{
        DefaultConfig: defaults,
        Configs:       perTool,
    },
}},
```

In this sketch, `defaults` is an `anthropic.BetaManagedAgentsAgentToolsetDefaultConfigParams` and `perTool` is a `[]anthropic.BetaManagedAgentsAgentToolConfigParamsUnion`.

**`anthropic.BetaSessionNewParams`** describes one session and is passed to `client.Beta.Sessions.New`. Async tools are enabled here, at the moment the session is created:

```go
AsyncTools: anthropic.BetaManagedAgentsSessionAsyncToolsParamsUnion{
    OfEnabled: &anthropic.BetaManagedAgentsSessionAsyncToolsEnabledParams{},
},
```

For the service's structure, the agent struct and its toolset belong in setup code that runs once and stores the agent ID. The `AsyncTools` field belongs in the code path that starts sessions using that stored ID.